A product designer at a campground-reservation startup, covering for the backend engineer, has the containers running and wants to try Claude against the private server using only a browser.

The Claude Console handles that test for MCP tunnels on Claude Platform, a research preview available by request. Following the quickstart, she opens the Sessions page at `platform.claude.com/sessions` and works through these steps:

1. Click **Create session**.
2. In the **Agent** dropdown, select **Create new agent**, give it a name, and keep the prefilled model.
3. Under **MCP servers**, click **MCP server**, select the tunnel, and set **Subdomain** to `echo` and **Path** to `mcp`.
4. Select an environment.
5. Click **Create session**.

Step 4 has a catch: a warning may say that the chosen environment blocks MCP servers. Anthropic's guidance titled "Use the tunnel in an agent" covers that case.